**Stopping sandboxed commands from tampering with output in Claude Code**

Redirecting or replacing output files was put out of reach for a command running in the sandbox in Claude Code 2.1.251 (August 28, 2026). To achieve this, the version changed two steps for sandboxed runs, the creation of the files and the later step of reading them back. The files concerned are the Bash command output files.